An infrastructure engineer at a freight logistics company scripts the setup of the URLs where Anthropic sends organization events. His access token has the `org:admin` scope, yet it can't even list those URLs. The token was scoped to the team's staging workspace.

That scoping explains the symptom. For organization webhooks, in beta on the Claude API, an `org:admin` token scoped to a workspace other than the organization's default workspace can't make any endpoint management request.

Three kinds of credential are accepted:

- An Admin API key
- An access token with the `org:admin` scope
- A personal or service account key scoped to the organization

An Admin API key can make every endpoint management request, so it covers his whole script. With the other usable credentials, the account's organization role determines which requests are allowed.